Before sending an app to Zoom App Marketplace review, a developer should check its listing material. Screenshots need to show what the app actually does, and the description has to be clear and accurate. Both the privacy policy URL and the terms of service URL must be valid, and the privacy policy URL must also be accessible. Support needs a configured email address or URL, and each required OAuth scope (a permission the app requests) needs a description. These checks are on the pre-submission checklist in the Marketplace Publishing & ISV Guide, part of the Zoom plugin in Anthropic's knowledge-work-plugins repository.